Supervising cost and handling human-in-the-loop steps on Claude Managed Agents does not require a long-lived connection, because webhooks on `session.status_idled` and `session.budget_reached` can serve those purposes. These patterns appear in anthropics/claude-cookbooks together with other production concerns: per-end-user credentials kept in vaults, MCP toolsets, residency through `inference_geo` pinning, and the CRUD verbs of the resource lifecycle. The tutorial that gathers them is `CMA_operate_in_production.ipynb`.